**Scaffolding a FastAPI FHIR project**

A developer starting a new FHIR API in Python can generate a FastAPI project that already has Pydantic v2 models, OperationOutcome helpers for error responses, and CRUD (create, read, update, delete) endpoints for the Patient resource. The command is `python scripts/setup_fhir_project.py my_fhir_api`. It is the quick start of the fhir-developer skill in Anthropic's Claude for Healthcare plugin, which is experimental, provided for evaluation against test or sandbox systems, and not validated for clinical use.